An accountant spends her working day in spreadsheets and finds code repositories unfamiliar. A colleague sent her a GitHub link to a course on writing prompts for Claude, and she hopes there is a friendlier way to take it.

Anthropic's Prompt Engineering Interactive Tutorial, found in the anthropics/courses repository, also exists as a Google Sheets version. That version uses Claude for Sheets, Anthropic's extension for Google Sheets. The tutorial's own README links to the spreadsheet and prefers it over the repository version, saying, "We recommend using that version as it is more user friendly."

To get there, the accountant opens the README in the `prompt_engineering_interactive_tutorial` folder, finds the note about Google Sheets under the course structure heading, and follows its link to take the tutorial in a spreadsheet.